# Checklist: extending a plugin inventory job from one organization to several

An inventory job built on the Plugins API reads one Claude Enterprise organization. The company has several Claude organizations linked under one parent organization and now wants the job to cover them all. Work through these items.

- [ ] **Replace the key.** A `read:plugins` key sees only the organization where it was created, and the same confinement applies to `write:plugins`. Cross-organization reads call for a `read:org_audit` or `read:compliance_org_data` key created for all linked organizations. The target organization must have access to the Plugins API.
- [ ] **Collect the IDs.** Each organization's UUID appears in claude.ai's settings. The `org_`-prefixed form works equally well.
- [ ] **Name the target on every read.** All `GET` endpoints take an `organization_id` query parameter, as in `GET /v1/organizations/plugins?organization_id=<organization UUID>`. Leaving it off reads the key's home organization. For a key that has no organization of its own, the parameter is mandatory.
- [ ] **Keep it off writes.** Write requests do not accept `organization_id`.
- [ ] **Handle `400`.** A value that is neither a UUID nor an `org_` ID is rejected with this status.
- [ ] **Handle `404`.** The named organization may sit outside the key's parent, or the API may be unavailable to it. The same status appears when a key that cannot read linked organizations names any organization but its own.
- [ ] **Note the wider reach.** A parent-bound key with either scope can use `organization_id` to download the files of plugins in members' personal marketplaces, in any organization under that parent with API access. The Compliance API Activity Feed can record those downloads, though it does not promise to.